`demand-received` is the skill in the claude-for-legal litigation-legal plugin that handles inbound triage of demand letters. The plugin's demand-draft skill, which writes outgoing letters and defaults to a plaintiff posture, routes certain users to it: in-house defense practitioners who receive demand letters more often than they send them.